The `access_type` setting on a Claude Platform user profile appears as `accessType` in Java and PHP and as `AccessType` in C# and Go. The Claude Console has no way to set it. This matters in Enterprise Frontier Safeguards (EFS) onboarding for one group of customers, those who buy API access from the platform. For such a customer, the platform creates the user profile with the API.